Lessons start in an hour at a piano school, and teachers can no longer see the practice-plan plugin. The latest upload did not clear its automatic check, and the repair will take a day.

Because the plugin is organization-owned and in a `manual` marketplace, the Plugins API lets the developer give it back first. The served version is the one that members get, and `served_version_id` sets it:

1. Set `served_version_id` to an earlier version whose content scan does not withhold the plugin.
2. After the fixed version's scan reads `pass` or `warn`, set `served_version_id` to the fixed version.

The first step has a lasting cost: it pins the plugin permanently. From then on, a fix is served only when someone chooses it, so the second step cannot be skipped. Uploading the repaired files alone leaves teachers on the earlier version.